Calling the tools of Anthropic's computer-use-best-practices demo manually, with no model involved, is possible through a development interface that ships with the demo in the claude-quickstarts repository. A user launches it with uvicorn and then invokes each tool directly:

```bash
python -m uvicorn dev_ui.tool_panel.server:app --reload
```

This interface is called the tool panel, and it is the example given under "Explore the dev UIs" in the demo's `first-run` skill for new users.